`/resume` is an example of a local-only Claude Code command, and commands of that kind don't work from the Claude app for iOS and Android. The mobile app is a client for Claude Code sessions that covers most of what a session needs, and this is one of its few limitations. For Remote Control, which connects the app to a session running on your own machine, a separate list of limitations names the commands that do work from mobile and how their behavior differs.